**`ToolError` messages are what Claude reads**

`ToolError` carries a message that becomes an error result for Claude in the browser toolset, a beta feature of Anthropic's Python and TypeScript SDKs. The run continues afterward. The exception can also come from the checks you configure: a URL policy, a file policy or the `confirm` callable used for approvals. In those cases the text is passed to Claude as written, so keep local paths out of it.